**My MCP resource fetches a user from an upstream API. Which errors should it throw when the ID is bad or the call fails?**

The resource-template example in the SDK v2 guide of Anthropic's mcp-builder skill separates the cases. A malformed URI variable gets a `ProtocolError` with `ProtocolErrorCode.InvalidParams`. `ResourceNotFoundError` is thrown only on an upstream 404, because only a 404 means the resource is missing. A 401, 429 or timeout keeps its own error. This code sits in the handler for `example://users/{userId}`, where `apiRequest` is the example's upstream helper and `ApiError` is its error class that keeps the HTTP status:

```typescript
if (!/^U\d+$/.test(String(userId))) {
  throw new ProtocolError(ProtocolErrorCode.InvalidParams, `User IDs look like U123, got "${userId}"`);
}
const user = await apiRequest<unknown>(`users/${userId}`, {}, ctx.mcpReq.signal).catch((error: unknown) => {
  if (error instanceof ApiError && error.status === 404) throw new ResourceNotFoundError(uri.href);
  throw error;
});
```